**Requesting structured responses from a Python agent**

Structured responses in the Python Agent SDK are requested with a dictionary that describes the format. For a JSON schema, the dictionary sets `"type"` to `"json_schema"` and carries the schema under the `"schema"` key. That dictionary is assigned to `output_format` on `ClaudeAgentOptions`, an option whose value is `None` unless you provide one.

```python
from claude_agent_sdk import ClaudeAgentOptions


def structured_options(schema: dict) -> ClaudeAgentOptions:
    return ClaudeAgentOptions(output_format={"type": "json_schema", "schema": schema})
```